Two service classes appear on the whiteboard for a wedding-planning app: one to reach Claude's stable features and another for an experimental one. The C# developer then goes looking for a second client type to back the experimental class.

The Anthropic C# SDK handles both kinds of call with `AnthropicClient`. It needs one import and one line:

```csharp
using Anthropic;

AnthropicClient client = new();
```

From that object, `client.Messages` makes non-beta Claude API calls and `client.Beta.Messages` makes beta calls, meaning those for features behind an `anthropic-beta` header. What changes between the two paths is the request types. `client.Messages.Create` takes the `MessageCreateParams` from `Anthropic.Models.Messages`, and `client.Beta.Messages.Create` takes the one from `Anthropic.Models.Beta.Messages`. Created with a bare `new()`, the client resolves credentials from the environment: `ANTHROPIC_API_KEY`, `ANTHROPIC_AUTH_TOKEN`, or an `ant auth login` profile.